**What the auditor cannot see**

An auditor who inspects an eval for a Claude API application reads its code, configuration and data. The reasons behind them are mostly invisible from there. A small case set may reflect a deadline, and an odd grading rule may be a trade-off the author chose on purpose. The person who built the eval almost always holds context of this kind. The audit report therefore has a modest aim: it surfaces things worth a second look, and it does not mark the author's work.

That aim shapes how each finding is phrased. The checks themselves are directives to the auditor, but the report should not read as one. A finding opens with wording such as "something worth looking at is...", "you might consider..." or "one thing that can cause trouble here is..." instead of "this is wrong". It then gives what was observed, why that might matter and one concrete change. The decision stays with the eval's owner, who may know that the change costs more than it returns.

The length of the report follows from the decision at stake. A user reads an audit because they are about to choose something, such as a model, a prompt or a configuration. The useful findings are the handful that matter for that choice, and an exhaustive or preachy inventory of deviations from an ideal makes them harder to spot.

Sometimes the handful is empty. When the eval satisfies the checks, the auditor says so. Finding nothing wrong is a legitimate result, and concerns invented to make the audit look thorough have no place in the report.